**Where do I hook up my Google Cloud workload to the Claude API through federation? I can't find the starting point in the Console.**

Start on the Workload identity page of the Claude Console, at `platform.claude.com/keys/workload-identity`. Click **Connect workload** and pick the **Google Cloud** tile. That opens a wizard for Workload Identity Federation (WIF), the feature that lets a workload trade its Google-signed identity token for a short-lived Claude API access token.

The wizard creates three resources: a federation issuer (the registration of Google as the token signer), an Anthropic service account, and a federation rule that binds your Google service account to it. If you would rather not click through the Console, send the same values to the Admin API.